**The seven tiers of `custom-connector` compared**

The `custom-connector` skill of the Claude for Manufacturing plugin reaches a plant system by working down an ordered set of access methods and stopping at the highest one that actually works. One way the tiers differ is in how fresh the resulting data is.

| Tier | Access method | Freshness |
|---|---|---|
| 1 | Vendor MCP | Live |
| 2 | Community MCP | Live |
| 3 | Scoped API wrapper | Live |
| 4 | Read-only database view | Stated cadence |
| 5 | Zapier bridge | Stated cadence |
| 6 | Screen automation (last resort) | Stated cadence |
| 7 | Scheduled export contract | Stated cadence |

At Tiers 1 to 3 nothing is scheduled, so there is no cadence to quote. A stated cadence belongs only to Tiers 4 to 7. The skill attaches a rule to this split: "Never promise a nightly sync a live connector does not do."

The deliverable also varies with the tier. The skill requires no connector of its own and reads whatever the target system exposes, whether that is an existing MCP, a documented API, a database view, a Zapier connector or a scheduled export. Depending on which tier the system actually supports, it produces setup instructions, a wrapper, a view definition, a Zap specification or an export specification.

One obligation is the same on all seven tiers. At every rung, the skill tells Claude to state plainly what the customer gets, what it costs, and how it will eventually break. A customer who lands on a vendor MCP is given those three answers just as a customer who lands on a scheduled export is.